An online course platform has a Claude Fable 5 agent that builds lesson plans over a long run. Teachers want to see each finished quiz verbatim while the rest is underway, and the developer needs a tool definition for that. The send-to-user tool delivers a message without ending the agent's turn:

```json
{
  "name": "send_to_user",
  "description": "Display a message directly to the user. Use this for progress updates, partial results, or content the user must see exactly as written before the task finishes.",
  "input_schema": {
    "type": "object",
    "properties": {
      "message": {
        "type": "string",
        "description": "The content to display to the user."
      }
    },
    "required": ["message"]
  }
}
```

The schema has one required string, `message`, which here holds the quiz. The application shows that string and returns a simple acknowledgement. The system prompt also needs an instruction to call the tool, because Claude Fable 5 rarely uses it otherwise.